**Why every citation carries a `[verify]` tag**

A lawyer who finds `[verify]` on every cite, along with a reviewer note saying that sources weren't verified, is looking at output produced without a research tool. That is how the Commercial Counsel plugin (`commercial-legal`, part of Anthropic's claude-for-legal repository on GitHub) behaves when nothing like CourtListener is connected. Its README puts it this way: "Connect a research tool first — the citation guardrails depend on it." Skills work with or without the tool; connecting one simply takes verification work off the user's plate.